To see the Linear × Claude Managed Agents example in its final claude-cookbooks form, before it relocated to claude-quickstarts, browse the repository at an earlier point in its history. The folder to open is `managed_agents/linear`, reachable at this address:

```
https://github.com/anthropics/claude-cookbooks/tree/a97b9a2dc300635f0c26b5e05d0b54bbe0279ee5/managed_agents/linear
```

In short form, the commit in that link is `a97b9a2`.